**`thinking={"type": "adaptive"}` in Python**

Setting `thinking` to `{"type": "adaptive"}` in a Claude Messages API request gets a response with thinking, the reasoning Claude does before it answers. In the Python SDK, the setting is an argument to `client.messages.create`, shown here with Claude Opus 5.6:

```python
import anthropic

client = anthropic.Anthropic()
prompt = "A $120 jacket is 25% off. What is the sale price?"

response = client.messages.create(
    model="claude-opus-5-6",
    max_tokens=16000,
    thinking={"type": "adaptive"},
    messages=[{"role": "user", "content": prompt}],
)
```

The `max_tokens` value has to cover thinking as well as the answer.